**Why use Skills for financial documents**

Claude's Excel, PowerPoint and PDF Skills let Claude create spreadsheet, slide and report files. They are the same Skills that power Claude Creates Files. The Claude Cookbook notebook "Claude Skills for financial applications", published on October 15, 2025 and configured for `claude-sonnet-5-5` through the Anthropic Python SDK, applies them to finance and draws conclusions about time, tokens and quality.

The financial dashboard use case shows the range of output. With the three Skills, the notebook builds Excel models that span multiple sheets and include formulas and charts. It turns financial data into PowerPoint presentations for executives, and it creates professional reports as PDFs.

On time, the notebook's claim is that Skills dramatically simplify financial document creation, so a job that would take hours by hand is finished in minutes. Its own three-document reporting pipeline is expected to run in 2 to 3 minutes in total.

On tokens, the units in which a request's input and output are counted, the notebook states that Skills consume about 90% fewer than manual instructions. The figure is approximate, and the point of comparison is manual instructions.

On quality, the notebook calls the results professional-grade, meaning that the generated documents can be used immediately in business contexts.

A request names the Skill it wants with a small object. This list selects the Excel Skill:

```python
[{"type": "anthropic", "skill_id": "xlsx", "version": "latest"}]
```

Replacing `xlsx` with `pptx` or `pdf` selects the PowerPoint or PDF Skill.